A `self_hosted` environment in Claude Managed Agents presents a memory store (public beta, text documents that persist across sessions) as a synced local copy, not a live mount. The SDK worker, `EnvironmentWorker`, downloads each attached store to `/mnt/memory/<store-name>/` and reconciles that copy with the store on an interval. Other sessions see a write only after a sync, and any conflict resolves in favor of the store.